Seeing only a picture or plain text where an explorable scientific result was expected is normal when Claude is open on a phone or tablet. Those devices show a Claude Science result in one of these two forms. Moving to a computer and opening the chat there gives access to the interactive viewer, the Claude Science feature for exploring results such as cell maps, structures, and animations.